The IT manager of a regional logistics firm has a backlog of servers waiting for updates. Several of the flaws on his list are already public, and he asks whether AI lets attackers move faster on holes that everyone knows about but not everyone has fixed.

These flaws are called N-days: vulnerabilities that have been disclosed but remain unpatched. Anthropic studied his question in an article dated June 8, 2026, titled "Measuring LLMs' impact on N-day exploits." LLM stands for large language model. In the article, Anthropic evaluated how much large language models can accelerate and automate N-day exploit development. That covers two things the manager cares about: how much quicker exploit writing becomes, and how much of it can be automated.